`hello-mcp` is a minimal Python MCP server for testing a Helm-deployed MCP tunnel on Claude Platform (research preview). It exposes one tool over streamable HTTP on port 9000:

```python
from mcp.server import MCPServer

mcp = MCPServer("hello-server")


@mcp.tool()
def hello(name: str = "world") -> str:
    """Say hello to someone."""
    return f"Hello, {name}!"


if __name__ == "__main__":
    mcp.run(transport="streamable-http", host="0.0.0.0", port=9000, stateless_http=True)
```

Deploy it behind a Kubernetes Service named `hello-mcp` on port 9000, and set `gateway.config.routes` to `echo: http://hello-mcp:9000`.